**Q: How many tabs in the crm-autopilot spreadsheet CRM, and why so few?**

Four: Contacts, Deals, Activity and Queue. That is the structure the crm-autopilot skill in Anthropic's Small Business plugin sets for its lightweight CRM, which Claude builds for owners who have no CRM. Contacts holds people, Deals holds opportunities, Activity is the log of emails, calls, meetings and notes, and Queue is a filtered view of open deals whose next step is missing or past due. The skill tells Claude to resist adding more. Its reasoning is that every extra field is one that goes stale and makes the sheet "feel like homework."